**A single-install tunnel with no CA to spare**

With just one install and all unrevoked certificate authorities (CAs) in use, a Claude Enterprise MCP tunnel operator who needs room turns to the Anthropic account team. Tunnels with more installs can drop a cluster or host that shares its CA with no other install, and they also go to the account team if no candidate exists. Where an unused CA does exist, it can be revoked even though a replacement has halted, as long as what halted it was the limit of two CAs. For research preview tunnels, release 3.0.0 is the minimum.